**I thought every ZDR mark needed an `elst_` list ID. What if the customer qualified some other way?**

A list version ID is for end customers matched against Anthropic's eligibility list. When a customer qualifies for zero data retention (ZDR) under criteria that Anthropic approved in writing, update their user profile with `POST /v1/user_profiles/{id}` and use the `policy` type, with no list version:

```json
{
  "policy_attestations": {
    "efs_edc_20261119": {"type": "policy"}
  }
}
```

Send the `platform-efs-attestation-2026-11-05` beta header with the update. Not every organization can use this value. If yours has to name a list version, sending `{"type": "policy"}` returns a `400` error.